`multiagent_20261001` is the type of Claude Managed Agents multiagent orchestration that Anthropic used for the orchestrator runs of its internal defect-search benchmark, a search for planted defects in a 201-part Python corpus. The orchestrator, the agent that delegates the work, ran at `high` effort. Its subagent was one predefined agent left at the default effort of its own model. That agent was called once for each part, with up to 25 calls running at a time. Inline agents and dynamic workflows were both turned off.